`text_delta` deltas supply the words of every text block in a streamed Claude Messages API response that uses web search, whether the block comes before or after the search. Each block starts empty, and each delta event names the block by `index`:

```sse
event: content_block_start
data: {"type":"content_block_start","index":0,"content_block":{"type":"text","text":""}}

event: content_block_delta
data: {"type":"content_block_delta","index":0,"delta":{"type":"text_delta","text":"I'll check"}}
```

A `ping` event, with data `{"type": "ping"}` and no `index`, can appear between the deltas.